Investigating a flagged agent in Claude Managed Agents is a four-step procedure that an administrator follows after risk detection raises a flag. The administrator opens the findings, reads the finding, applies the fix, and finally updates the agent's existing sessions. The aim is to see what happened and to stop it from happening again. A support triage agent, for example, might have a high-risk session because it obeyed instructions that were hidden in a ticket.